**Providing remote MCP servers to Claude Code users without a file**

Team and Enterprise admins who want to hand developers remote MCP servers through server-managed settings can do so once Claude Code is at v2.1.259 or later. Only two server types qualify, `http` and `sse`. This approach doesn't take exclusive control in the way that a `managed-mcp.json` file does, and that file isn't deliverable through server-managed settings anyway. The setting to use is `managedMcpServers`.